The engineering manager at a small agency, Noor, sees that one developer's Claude Code token usage climbed sharply this week. The developer explains that she stopped working on one task at a time and now keeps four sessions going, some of which delegate to several helpers.

That change can account for the jump. Running several Claude Code sessions or subagents at once multiplies token usage. Subagents are delegated workers that do a side task in their own context inside a session, and they count toward this effect just as separate sessions do.

Noor can use this when setting team habits: before someone hands off many background sessions or runs `/batch`, which splits a change among 5 to 30 subagents, they should expect more tokens to be consumed. Claude Code's Costs documentation covers usage and rate limit details.